The deploy tool at a veterinary-clinic chain switches on an error code to explain failed plugin uploads, finds no code, and prints "unknown failure". Its author also wonders whether a half-saved plugin needs cleaning up.

In the Claude Enterprise Plugins API, two calls upload files: `POST /v1/organizations/plugins` creates a plugin, and `POST /v1/organizations/plugins/{plugin_id}/versions` creates a version. An upload refused for breaking an upload requirement gets `400`, unless that rule says otherwise (a body over 200 MB gets `413`). No plugin or version is stored, so no cleanup is needed.

That `400` has no `error_code`. The tool should print `message`, which says what is wrong. The message might not list every problem, so a corrected upload can be refused for a further reason. The server also makes other checks, so an upload that satisfies every documented rule can still be refused.